**Briefing: what decides HD quality in Zoom Meetings and in Zoom's web SDK**

This briefing reports what the HD video resolution guide in the partner-built Zoom plugin for Claude says about two Zoom products that handle HD differently.

**Zoom Meetings, Group HD.** These rules apply to the meetings product and not to the SDK. Group HD allows no more than 2 video participants, whether the resolution is 720p or 1080p. A third participant turning video on sends quality back to standard definition. Full-screen mode and active speaker mode are both required at either resolution, and mobile is supported at neither. The hardware and network needs rise with resolution: 720p needs a minimum-spec CPU and 1.5 Mbps of bandwidth, while 1080p needs an i7 Quad Core or better CPU and 3.0 Mbps.

**Zoom web SDK, v2 and later.** Video runs in one of two modes:

- **WebRTC**, the primary mode, brings enhanced performance, adaptive bitrate and better congestion control.
- **WebAssembly**, the fallback mode, runs a custom Zoom codec, is more reliable at 720p and supports virtual backgrounds.

The choice between WebRTC and WebAssembly is automatic in SDK v2, and it is based on network and device conditions.

A report of lost HD therefore needs the product identified first. For Group HD in Zoom Meetings, the items to review are the number of participants with video on, the view modes, whether the device is mobile, the CPU and the bandwidth.